**Seems wasteful to bin three decent paragraphs just because the Claude API declined near the end. Can I show them with a "cut short" label?**

Discard them. When `stop_reason` is `refusal`, throw away whatever partial output came with the response. In its place, show the user one of two things: the `explanation` from `stop_details`, or a message your app writes itself. Keep your own message ready in any case, since `explanation` can be `null`.

Streaming takes additional work. A streaming refusal can arrive after text has already reached the screen, so a streaming app has to handle that case too, and it can't treat visible text as proof that the request went through.